# Briefing: how triage-nda draws the boundary around confidential information

**Subject.** The triage-nda skill, part of the Legal plugin in Anthropic's knowledge-work-plugins GitHub repository, instructs Claude on screening non-disclosure agreements (NDAs). Three of its standard positions govern what counts as protected information and who may use it.

**What the definition should cover.** The skill wants confidential information limited to what is non-public and disclosed in connection with the stated purpose, with clear exclusions. Faced with an overbroad definition, its redline keeps two kinds of information in scope. One is information marked or identified as confidential. The other is information that a reasonable person would understand to be confidential, judged by the nature of the information and the circumstances in which it was disclosed.

**What must be carved out.** Information that is independently developed, without reference to or use of the disclosing party's confidential information, needs an explicit exception. The skill treats this carveout as mandatory and adds the standard wording when it is absent. Its warning is that an NDA without it could give rise to claims that internally developed products or features came from the counterparty's confidential information.

**What the recipient may keep using.** The skill's stance on residuals clauses is resistance, since an overly broad one amounts to a license to use the disclosing party's confidential information for any purpose. If such a clause is required, it should reach no further than general ideas, concepts, know-how or techniques held in the unaided memory of people who had authorized access. Trade secrets and patentable information are to be explicitly excluded, and no IP license is granted.

**Standing caveat.** Claude is told always to note that the triage is a screening tool, and that any item the user is unsure about should be reviewed by counsel.